**Who has full control of the Security posture page?**

*I've always assumed only the Primary owner could do everything on the Security posture page in claude.ai, especially switching it off. Is that right?*

No, full control is shared by three kinds of members: an **Owner**, a **Primary owner**, and anyone whose access comes from a custom role with **Owner access**, which is a row on the custom role's **Admin permissions** tab. All three have identical abilities on the Security posture page. They can see it, attest on it, clear an attestation, and turn the page off and back on. A custom role works here only if the member's role type on the Members page is **Custom**.